Diabetes due to an underlying condition has its own ICD-10 diagnosis category, E08. Someone reviewing documentation who wants every code in that group can ask Claude, "What ICD-10 codes exist in the category E08 for diabetes due to underlying condition?" Category header codes are groupings and cannot be billed; only fully specified codes are valid for billing. Listing the codes of a diagnosis category in this way relies on the ICD-10 connector, which gives Claude the 2026 ICD-10-CM and ICD-10-PCS code sets.